A freelance developer, Tomás, is quoting a job for a small design studio. The owner wants a tool that sorts staff into groups in the studio's Claude organization automatically, and Tomás has found a Claude API call that seems to do it: `POST /v1/organizations/rbac_groups/{rbac_group_id}/members`, which adds a User to an RBAC Group.

Before estimating hours, he needs to ask whether the studio is a Claude Enterprise organization. The RBAC Groups API, including this Add RBAC Group Member endpoint, is available to Claude Enterprise organizations only. If the studio is not one, the tool cannot be built on this API. If it is, Tomás can proceed, with one more check: a group provisioned by an identity provider (source type `"scim"`) cannot have its membership modified through the API.